The four developers behind a crossword-generation service have booked Friday afternoon to bring their own encryption key to Claude Platform, and they expect nothing else to shift.

Customer-managed encryption keys (CMEK) do alter some features, so the team should review Anthropic's list of what is turned off or changed before setup. It names four areas: the Claude Console Playground, structured outputs with Claude Fable or Claude Mythos models, organization webhooks (beta), and zero data retention (ZDR).

Two cautions belong in that review. The list is not exhaustive, so other features may change as well. In addition, a beta or research preview feature that Anthropic's CMEK coverage documentation for Claude Platform never mentions might not be covered by CMEK. If the clue-writing pipeline depends on such a feature, the team can't count on its key protecting that data.